Ravi sets up a fresh Linux workstation for a data engineer, and `/login` in Claude Code refuses to sign in through the company's cloud gateway. A network colleague had recently edited the policy on that machine.

The setting involved is `gatewayInternalNetworks` in Claude Code's managed settings, the policy that an organization deploys to developers' machines through a managed source such as a file, an MDM policy, or server-managed settings. When an invalid `gatewayInternalNetworks` value comes from the highest managed source on the machine, `/login` refuses new cloud gateway sign-ins on that machine until the value is fixed.

Because the condition depends on which source supplies the value, Ravi runs `claude doctor`, which lists each invalid entry with its source and field. If the entry comes from the file, he corrects it in `/etc/claude-code/managed-settings.json` and tries `/login` again.